**We've never set up a marketplace. If I upload a plugin without naming one, where does it land? Can I attach a changelog too?**

It goes into your library marketplace, which is created on first use. In the Plugins API (Claude Enterprise organizations only), `POST /v1/organizations/plugins` takes a `multipart/form-data` body with three fields:

- `files[]` holds one `.zip` or `.plugin` archive, or one part for each file.
- `marketplace_id` is optional. When given, it must be an organization-owned `manual` marketplace. The library marketplace is the default.
- `release_notes` is optional and holds up to 5,000 characters.

Your changelog belongs in `release_notes`. That text is shown in claude.ai's version history and is returned on the version.